**Decision guide: which part of Kepler's pipeline takes which job**

Kepler split the workflows behind Kepler Finance, its financial research platform, into a multi-stage pipeline. The guide below reflects the assignments that Anthropic reported on April 30, 2026.

**Does the step need complex reasoning?** Decomposing an analyst's intent, resolving ambiguity and producing a structured execution plan went to Opus 4.7.

**Is the task more constrained and higher in throughput?** Kepler matched those stages to Sonnet 4.6.

**Must the operation be provably correct?** Computing a ratio and resolving a fiscal period are examples. For every such operation Kepler built deterministic execution environments that Claude can invoke.

**Does a financial concept need an exact meaning?** Kepler's proprietary ontology links concepts to precise definitions and formulas and is customizable on a per-use basis.

**Is it a recall task?** Kepler trained specialized models of its own for recall. Some are built on Claude as the foundation, and others are proprietary to Kepler. Anthropic's article gives their accuracy as 94% on tasks like mapping financial statement labels to standardized taxonomy codes, where other models reached 38-46%.

**Is it one of the most common workflows?** Kepler built recurring, customizable skills for these. Examples are enterprise value calculations that handle preferred shares, convertibles and minority interests in complex capital structures, and segment revenue waterfall reconciliation across reporting period changes. A skill coordinates deterministic and nondeterministic stages and is designed to be idempotent, so identical input always generates identical output.

One rule holds whichever branch applies: Kepler enforces security and access control restrictions at every step, governing the data sources that each user can pull from.